Owning the storage and being able to read its contents are separate matters under Enterprise Frontier Safeguards (EFS), which is in beta. Prompts, responses, and model reasoning are written to your bucket encrypted in a format that belongs to Anthropic, and your staff can't read them there. EFS calls this encrypted material Sealed Safety Data, and its location in storage you own is why EFS is Zero Data Retention (ZDR).